Finance at a museum audio-guide company asks two things about the scripts it generates with Claude Sonnet 5: will the launch discount run out, and why do token counts look larger when the exhibit notes have not changed?

On price, Claude Sonnet 5 (`claude-sonnet-5`) arrived on June 30, 2026 at $2 / $10 USD per MTok (million tokens). That rate was labeled introductory at launch, and it was made the standard price on August 10, 2026.

On counts, the model came with a new tokenizer, the component that splits text into tokens. It produced approximately 30% more tokens for the same text. That figure was an approximation, since the exact increase depended on the content and the shape of the workload. The developer therefore runs a sample of real exhibit notes through Claude Sonnet 5 and budgets from the observed counts instead of multiplying old numbers by a flat factor.